How does a pod find a server by name when it can't look names up? An engineer building an offline subtitle-timing agent hits that question while configuring self-hosted Claude Managed Agents on Kubernetes. A sandbox pod in `egress.mode: closed` has no DNS, so it has to be given the server's IP address. Once the server is installed, print that address:

```bash
kubectl -n cma-server get svc cma-server -o jsonpath='{.spec.clusterIP}'
```

Put the result in `cma-values.yaml`, as the `address` of this entry under `egress.closed.hosts`:

```yaml
- name: cma-server.cma-server.svc
  address: 10.96.0.20   # your server's address
```

One server setting changes the names. If the server values file has `earlierNames: true`, the Service is called `cma-onprem`, and that name belongs both in the `kubectl` command and in the entry's `name` value.